Derek has never interviewed anyone, and tomorrow he meets applicants for a dispatcher job at his delivery business. He needs ways to open a question and something to say when an answer stays thin. The interview guide reference in the job-post-builder skill of Anthropic's small-business plugin suggests stems for behavioral questions, the kind that surface real evidence: "Tell me about a time you...", "Describe a moment when you had to..." and "Walk me through how you...". He completes them with, in order, a relevant situation, a challenge, and a process or decision relevant to the role.

To go deeper, he can use any of the reference's follow-up probes:

- "What was the outcome?"
- "What would you do differently?"
- "Who else was involved and what was your specific role?"
- "What was the hardest part?"